A wholesale florist's ordering portal gets messages about wilted stems, late vans and invoice errors. Its developer has built a sorter on the Claude API and wrote the launch checklist alone, with lines such as "fast enough" and "mostly right." The support manager reads it and cannot tell what would count as a failure.

The checklist needs to become a set of success criteria for Claude ticket routing, and those have two properties. First, they are measurable, with benchmarks, thresholds and goals. Second, they are defined together with the support team. In practice, the developer and the agents sit down and replace "mostly right" with a routing accuracy target. Routing accuracy is the share of tickets assigned correctly on the first try, and industry benchmarks often aim for 90–95 percent. "Fast enough" becomes a time-to-assignment goal, where best-in-class systems often average under 5 minutes.